The operations lead at a travel startup, Nadia, tracks in a spreadsheet which stored secrets belong to production, because their labels are vague. Her company uses Claude Platform on AWS, and she would rather keep that information on the secrets themselves.

The beta Update a Credential endpoint sets a vault credential's readable name and metadata in one SigV4-signed request:

```bash
curl https://aws-external-anthropic.$AWS_REGION.api.aws/v1/vaults/$VAULT_ID/credentials/$CREDENTIAL_ID \
    -H 'Content-Type: application/json' \
    -H 'anthropic-version: 2026-10-21' \
    -H 'anthropic-beta: managed-agents-2026-04-01' \
    --aws-sigv4 "aws:amz:$AWS_REGION:aws-external-anthropic" \
    --user "$AWS_ACCESS_KEY_ID:$AWS_SECRET_ACCESS_KEY" \
    -H "x-amz-security-token: $AWS_SESSION_TOKEN" \
    -H "anthropic-workspace-id: $ANTHROPIC_AWS_WORKSPACE_ID" \
    -d '{"display_name": "Example credential", "metadata": {"environment": "production"}}'
```

Nadia substitutes her own label, since `display_name` accepts 1-255 characters. The `metadata` field is a patch, so `environment` is added or overwritten while keys she leaves out are preserved. Setting a key to `null` deletes it.